# Design note: how far each simulator switch reaches in Claude Code Desktop

Before changing a setting that affects the iOS Simulator pane (public beta, Claude Code Desktop on macOS) or the tools Claude uses to control simulators, work out who else the change touches.

**Simulator access in the desktop app's settings.** A user who turns this off takes away Claude's simulator tools.

**Strict sandbox mode, across one person's projects.** When this mode and Bash sandboxing are on, Claude can't build or run the app with its simulator tools. Allowing that takes two steps: turn off the **Strict sandbox mode** toggle under **Settings > Code** or **Settings > Claude Code**, depending on which appears, and remove `"allowUnsandboxedCommands": false` from the `sandbox` object in each user, project, or local settings file that still has it. The toggle edits user settings, which cover every project. It also lets Claude retry shell commands outside the sandbox.

**The project settings file, across a team.** Removing that entry from `.claude/settings.json` and committing the edit extends the change to teammates.

**The Mobile simulators toggle, across an organization.** On Team and Enterprise plans, an Owner who sees this toggle at **Organization settings > Claude Code** (https://claude.ai/admin-settings/claude-code) can turn it off, which disables the pane and Claude's simulator tools for the organization. Shell commands such as `xcodebuild` and `xcrun simctl` remain available to Claude.

**Timing of the organization change.** Members who quit and reopen Claude Desktop get it immediately. Otherwise Claude's simulator tools stay on until the app next checks for the change, roughly hourly.